**Server restart as step three of stopping a grant**

The server restart is the third of four steps for stopping an agent's access under workload authorization grants (beta) in self-hosted Claude Managed Agents, where the server obtains OAuth tokens for agents calling protected MCP servers. It follows removing the MCP server's entries and having the authorization server refuse the agent. All servers have to restart; until they do, a token still held becomes usable again if the entry returns. Step four is revoking any other vault credential for that MCP server wherever it was issued.